`client.messages.stream()` and `client.beta.messages.toolRunner()` are helpers in the Anthropic TypeScript SDK that don't return an `APIPromise`, the promise type behind most SDK methods. As a result, `.asResponse()`, which yields the raw `fetch()` `Response`, isn't available on them. Their response headers are still reachable. For `client.messages.stream()`, call `.withResponse()` on the stream. For the beta `client.beta.messages.toolRunner()` helper, use SDK middleware.